The Oxylabs Web API plugin for Claude has three included items. One is a connection that shares the plugin's name, Oxylabs Web API, and connects to `mcp.oxylabs.io`. The other two are components named `oxylabs-web-api`, which searches the live web and reads pages, and `oxylabs-web-research`, which answers questions from live web sources with citations.